**Decision guide: whose video, and at what resolution, in Zoom Windows raw capture**

An app that captures raw video with the Zoom Windows Meeting SDK makes two choices before any frame arrives. The raw video capture guide in the partner-built Zoom plugin (Anthropic's knowledge-work-plugins repository) lays out the options.

**Choice one: the target user**

| To capture | Approach |
|---|---|
| Everyone in the meeting | Loop through the participant list and subscribe to each ID |
| The active speaker | `IMeetingVideoController()->GetActiveVideoUserID()` |
| The app's own user | `IMeetingParticipantsController()->GetMySelfUser()->GetUserID()` |
| One person, known by name | Loop through the list and match `GetUserName()` |

Matching by name needs one extra lookup per ID, because the participant list holds only numbers. With `participantsCtrl` as the `IMeetingParticipantsController*`, the call `participantsCtrl->GetUserByUserID(userId)` returns an `IUserInfo*`, and `GetUserName()` on that object returns the name as a `const wchar_t*`. The guide checks the pointer before using it and displays the name with `std::wcout`.

**Choice two: the resolution**

The renderer object, called `videoHelper` in the guide, accepts a resolution of 90P, 180P, 360P, 720P or 1080P. Higher settings give better quality and use more CPU and bandwidth. The guide's example picks 720P.

**Applying both choices**

Order matters here: the resolution is set first, and the subscription follows.

```cpp
videoHelper->setRawDataResolution(ZoomSDKResolution_720P);

SDKError err = videoHelper->subscribe(userId, RAW_DATA_TYPE_VIDEO);
if (err != SDKERR_SUCCESS) {
    std::cerr << "[VIDEO] Subscribe failed: " << err << std::endl;
    return;
}
```

After a successful subscription, the user's frames are delivered asynchronously to the `onRawDataFrameReceived()` callback.